The git proxy and the vault each authenticate one step of the pull request flow in Claude Managed Agents (beta). After the agent edits files in a repo mounted as a `github_repository` resource, it pushes its branch with `git` through the `bash` tool. Anthropic's git proxy authenticates that push using the resource's `authorization_token`. The vault, which stores the GitHub MCP OAuth credential, takes over for the last step: the agent calls the GitHub MCP server's `create_pull_request` tool, and that call is authenticated via the vault.